A finance director budgeting tester hours asks how many items must be examined for a yearly review, a monthly reconciliation and a daily check.

The sox-testing skill in Anthropic's Finance & Accounting plugin (repository anthropics/knowledge-work-plugins) recommends SOX sample sizes by how often a control operates. An annual control has a population of 1, and that 1 instance is tested. A quarterly control (population 4) samples 2. Monthly (12) samples 2–4, weekly (52) samples 5–15, and daily (about 250) samples 20–40, with the position in each range based on risk. Per-transaction controls have a population that varies, and they sample 25–60 based on risk and volume.

For his three controls, that means 1 item, 2–4 items and 20–40 items. These are the skill's recommendations rather than audit advice, and qualified financial professionals should review the work before it is used in audit documentation.